# Briefing for maintainers: releasing a Claude Code plugin

This briefing collects the advice on portability, maintenance and plugin conflicts given by the plugin-structure skill, which belongs to the plugin-dev plugin in Anthropic's claude-plugins-official repository.

**Portability.** A plugin's install location varies with the installation method, the operating system and user preferences. The skill sets out four practices. Paths should always go through the `${CLAUDE_PLUGIN_ROOT}` environment variable and never be hardcoded. The plugin should be verified on macOS, Linux and Windows. Its dependencies should be documented as a list of required tools and their versions. System-specific features should be avoided in favor of portable bash and Python constructs.

**Maintenance.** Four more practices apply as the plugin changes. The version in the `plugin.json` manifest is updated for each release. Deprecation is graceful, meaning that old components are clearly marked before they are removed. Breaking changes that affect existing users are documented. After any change, the maintainer verifies that all components still work.

**Conflicts with other plugins.** The skill recommends component names that are unique and descriptive. If needed, commands can be namespaced with the plugin's name, and command prefixes are worth considering for related functionality. Potential conflicts go in the plugin README.

**What ends up in writing.** Three of these practices produce documentation:

1. The list of required tools and versions.
2. Notes on breaking changes for existing users.
3. The README's account of potential conflicts with other plugins.